**Q: I add client codes to Zoom Phone call logs with PUT. The same method works for call history, right?**

No, the method differs by record type. The Zoom Phone API uses PUT to add a client code to a call log and PATCH to add one to a call history:

```
PATCH /phone/call_history/{callLogId}/client_code
PUT   /phone/call_logs/{callLogId}/client_code
```

The PATCH operation is `addClientCodeToCallHistory`, and the PUT operation is `addClientCodeToCallLog`. Both paths end in `/client_code` and both name their parameter `callLogId`, even the call history one. These entries come from the Call Logs tag of the Phone API reference in the Zoom plugin, a partner-built plugin in Anthropic's knowledge-work-plugins repository.